**Combining `defaultMode: "auto"` with `denyInsteadOfPrompting`**

`defaultMode` and `denyInsteadOfPrompting` can be used together in Claude Code's `permissions` object. With `"auto"`, sessions start in auto mode, where a background classifier checks actions in place of routine prompts. With `true` for the second key, whatever would still fall back to a prompt is denied. Put both in `~/.claude/settings.json`; the second key needs v2.1.319 or later.

```json
{
  "permissions": {
    "defaultMode": "auto",
    "denyInsteadOfPrompting": true
  }
}
```